Suppose a research agent on the Claude API logs 60,000 uncached and newly cached input tokens on a late turn, but only 2,000 tokens read from cache. That ratio is backwards, since an agent loop should bill most of its input as cache reads. Either prompt caching is not engaged or the prefix is shifting between requests, so inspect both. The measure behind this diagnosis is the cache-read share: `cache_read_input_tokens` compared with the sum of `input_tokens` and `cache_creation_input_tokens` in the response's `usage`.